**Q: Two logouts in the `ant` CLI, `--profile` and `--all`. Which one after a Claude Console admin session?**

Both revoke tokens on the server. They differ in what they remove from your machine.

```bash
ant auth logout --profile admin   # deletes this profile's credential
ant auth logout --all             # removes every profile and credential
```

Pick according to your profiles. If you have another profile and have already switched back to it, the `admin` credential is still on disk. Use `--profile` with that profile's name when you won't need the credential for your next admin session. If the profile you used for the `org:admin` sign-in is your only one, there is nothing to switch to. Run `--all` so that it doesn't remain the active profile.